**Q: I've already set up caching and streaming and tightened my agent loop. Still too slow. What's left, and what will it cost me?**

What remains is the tradeoff group of Claude API latency levers: fast mode, effort, model choice, thinking off, and limits on the longest task. Each one buys seconds by giving up something else, namely dollars, capability or answers.

You have reached them in the default order. Request and display settings come first because they aim not to change what the model can do. Loop and output changes come second, and these cover input tokens and output tokens as well as the agent loop, so check those too if you haven't. Tradeoffs are tested last. Run each through your eval so that what you give up is measured beside the time saved.